**I'm new to our IT team and heard that Claude now hooks into security products. What kinds of products are we talking about?**

The 28 integrations that Anthropic announced for Claude cover security and compliance tools in several categories. Four are named as examples: DLP (data loss prevention), SIEM (security information and event management), identity, and eDiscovery (electronic discovery). Anthropic introduced that list with the words "such as," so those four are not presented as the complete set of categories. All of the integrations are built on the Claude Compliance API, and some were in preview or coming soon when they were announced.